A newsroom research tool launches many customized agent runs. Its developer keeps a side table that maps each run to the agent it started from and to the settings it ended up with, computing the final settings by hand.

Claude Managed Agents (beta) returns both pieces when a session is created with an `agent_with_overrides` object, the form that changes an agent's configuration for one session. The `agent` object in the response reflects the configuration the session runs with after overrides are applied. Its `id` and `version` still identify the base agent and version underneath, which makes each session traceable. In the Python SDK:

```python
session = client.beta.sessions.create(
    agent={
        "type": "agent_with_overrides",
        "id": agent.id,
        "model": {"id": "claude-sonnet-5-6"},
    },
    environment_id=environment.id,
)
print(session.agent.model.id)
print(session.agent.id, session.agent.version)
```

The first line prints the overriding model, and the second prints the base agent and version.